**Does Anthropic show anywhere what a properly organized Claude Code prompt for a whole project looks like?**

Yes. The appendix (Chapter 08) of Anthropic's guide "Scaling agentic coding across your organization" contains a "well-structured prompt example." It is a sample prompt asking Claude Code to build a REST API for user management, and it opens with this command:

```
claude-code --task "Build a complete REST API for user management with authentication, validation, and comprehensive testing"
```

After naming the tech stack and the expected endpoints, the prompt gives separate sections for the data model, security, validation, error handling, response formats, testing, additional features, project structure, deliverables, performance considerations and development standards.